**Q: With Claude's prompt caching, which request fills the cache and which one benefits from it?**

The initial request fills it, and the follow-up requests benefit. On the initial request, Claude processes your message and writes the computational work to a cache. That work is the preprocessing Claude does on input before generating: tokenizing, creating embeddings and adding context.

On a follow-up request, when Claude sees the same content again, it reads the previously processed work from the cache instead of starting over. For example, the work done on the prompt "Please summarize this" is written on the first request and read on the next one that repeats it. The content must match exactly, and the Claude Academy course "Claude with Google Cloud's Vertex AI" puts the cache's lifespan at 5 minutes.